`warn-sensitive-files`, an example rule in the hookify plugin from Anthropic's anthropics/claude-plugins-official repository, has exactly one condition. Hookify rules are markdown files whose YAML frontmatter defines what to watch for, and here the condition is a single item under `conditions` with three keys:

```yaml
conditions:
  - field: file_path
    operator: regex_match
    pattern: \.env$|\.env\.|credentials|secrets
```

The `field` key is set to `file_path`, the `operator` key to `regex_match`, and the `pattern` key to the regular expression `\.env$|\.env\.|credentials|secrets`.